**What can I actually do with the Teable plugin in the Claude marketplace?**

The Teable plugin, made by Teable, lets you work with your Teable projects from Claude. You can browse tables and their fields, and you can query, create, update and delete records. SQL is supported too, but only read-only SQL, so a SQL statement run through the plugin looks data up without changing it. Past those operations, the plugin reaches the rest of the Teable API. It also covers app development: you can build Teable apps locally using the `teable` command-line tool (CLI).